**Thinking in Claude Opus 5.6: how much there is, where it is counted, and what you can see**

Three request settings on the Claude API govern thinking in Claude Opus 5.6, and each answers a separate question.

*How much does the model think?* The main control is effort, set through `output_config.effort`. Its default, `medium`, is the recommended starting point. The level names don't carry over exactly from Claude Opus 5.5, because a given level produces a different amount of thinking on Claude Opus 5.6. Run several levels on your own tasks, `low` among them, and compare quality, tokens and cost per task.

*Where is the thinking counted?* It counts toward `max_tokens`, whether or not it is returned to you. A long turn can therefore hit a low limit and be cut off. For agentic coding, use 128,000 and stream the response.

*What becomes visible?* Claude Opus 5.6 sends its plan and most short updates as `text` blocks. An update longer than a sentence or two arrives as a progress-update `thinking` block, which is empty by default. The `"display": "updates"` setting, available with the `thinking-display-updates-2026-08-18` beta, puts a summary of the update in each such block, and the model's reasoning stays hidden.

For an agentic coding request sent with that beta, the relevant fields look like this:

```json
{
  "max_tokens": 128000,
  "output_config": {"effort": "medium"},
  "thinking": {"type": "adaptive", "display": "updates"}
}
```

An interface that should display both kinds of update then shows the user the `text` blocks along with each `thinking` block that has text in it.